**Previewing a daily brief without posting it**

To see what Anthropic's daily-brief agent (a Claude Managed Agents quickstart in anthropics/claude-quickstarts) would write without anything appearing in Slack, use a dry run. The brief then shows up in the agent's final message instead of the channel, and the bookmarks marking how far each input has been read stay where they are, because the agent is unable to move them. The switch is a single edit to `deployment.md`, followed by an apply: give the `state` memory store the value `access: read_only`.